An assistant principal observing science classes often reads objectives that blur content and skills into one vague sentence, and she cannot tell what students should actually do. Lessons from the `k12-lesson-plan-creation` skill, in Anthropic's anthropics/k12-teacher-skills repository, state three-dimensional learning targets as three separate bullets, one per dimension, each labeled with its spelled-out name:

- **Science and Engineering Practice**: "Students will [practice verb] to [purpose]"
- **Disciplinary Core Idea**: "Students will understand that [specific content idea]"
- **Crosscutting Concept**: "Students will apply [named concept] to [specific use]"

The skill's science guidance says not to merge the dimensions into a single vague objective. With the names written out in full rather than abbreviated, she can find the practice, the content idea and the concept at a glance.